### Recognizing a Claude Tag credential object in logs

*Our logs show an object with an `apc_` ID and fields I never sent. What is it, and what do those fields mean?*

That's a Claude Tag Bundle credential as the Claude Tag API returns it. The API, a beta for Claude Enterprise organizations only, adds these fields to the ones you sent:

- `type`: always `bundle_credential`.
- `id`: the credential's ID, starting with `apc_`.
- `bundle_id`: the ID of the Bundle.
- `read_only`: a boolean, `true` for a read-only credential.
- `created_at` and `updated_at`: RFC 3339 timestamps for when the credential was added and last changed.

A `last_used_at` timestamp is there too. Secret fields are absent from the returned `auth`.